**Which MCP tunnel proxy errors mean "two settings disagree" rather than "the network is down"? Building a triage sheet for Claude Enterprise.**

Put these two on the sheet.

- **`no route for host`:** On Docker Compose, each name listed under `servers` in `config/tunnel-client.yaml` needs a route in `config/mcp-proxy.yaml`. Add the missing routes.
- **`refused inner TLS handshake`:** The log line includes a `tunnel_domain` value. Compare it with the tunnel's page, which an Owner (Owner or Primary Owner) opens in claude.ai under **Organization settings > Tunnels**. If the two differ, correct the wrong tunnel domain or ID.

Both messages appear in the proxy's log. After you edit a setting, apply the change to the install.